An invoice reconciliation service parses Claude's JSON reply and marks the ticket closed. Occasionally a ticket closes while the ledger comparison job is still going, and the JSON lacks the comparison's outcome.

The service combines structured outputs with async tools on the Claude Messages API, and the combination is supported. With async tools, the app answers a slow call with a `tool_result` whose `status` is `"running"` and sends the outcome later. Claude can end its turn while that call is still in progress, so receiving JSON does not establish that the work is over.

There are two fixes. Add a field to the schema that states whether the work has finished, or have the service check its own list of running calls before treating the response as final. The API doesn't report which calls are running. When the job completes after Claude ended its turn, send the result in a new `user` message.